**Q: Typing `--profile research` on every single `ant` command is getting old. Can it just be remembered?**

Yes. Make it the default profile of Anthropic's `ant` CLI:

```sh
ant profile activate research
```

A profile is a named, saved login, and `ant profile activate <name>` switches which one `ant` uses by default. From then on, a plain `ant models list` runs under `research` until another profile becomes active.

The active profile comes last in `ant`'s credential order. An exported `ANTHROPIC_API_KEY` or `ANTHROPIC_AUTH_TOKEN` overrides it, and so does a profile named in `ANTHROPIC_PROFILE`. If commands still act on another workspace after you activate, `ant auth status` shows which credential source and profile won.